**Same agent, two sandboxes: a side-by-side lesson for Claude Managed Agents**

Picture a test-fixing agent in Claude Managed Agents (beta) on the Claude API. It reads a GitHub repository, runs the tests with bash, edits files and consults a memory store. Its model, prompt and tools are set on the agent, so that definition doesn't vary with the environment. The environment settles only where the tools and code execute: in a cloud environment that Anthropic runs, or in a self-hosted sandbox on your infrastructure.

| Moment in the session | Cloud environment | Self-hosted sandbox |
| --- | --- | --- |
| The sandbox is created and ended | Anthropic manages it | You manage it |
| The repository becomes available | Anthropic mounts it | You mount it |
| Memory appears at `/mnt/memory/` | Anthropic mounts the store | The store is downloaded there, and the worker syncs it |
| The next tool is chosen | Claude, on Anthropic's side | Claude, on Anthropic's side |
| The tests run | In an Anthropic-managed sandbox | On your machines, through the worker |

The worker in the right-hand column is a program that you run. It carries out bash and file tool calls, sends back every result, and can also serve custom tools.

The left-hand column has no equivalent program, because you host and operate nothing. Your input is limited to the environment's network rules and whichever extra packages the tests need.

The memory row changes on Claude Platform on AWS and Claude Models on Google Cloud (Anthropic managed), where only cloud environment sessions can use memory stores.